A food-delivery service checks a shared quota store before each Claude call from its PHP backend. The check lives in middleware, code that the Anthropic PHP SDK runs around every HTTP request. Sometimes the store is briefly busy, and the developer wants another attempt. Other times the quota is spent, and he wants the calling code to catch his own error.

The class he throws decides the outcome. Ordinarily an exception from middleware arrives at the calling code unchanged, so a custom quota exception can be caught as itself. Two types are special:

- `Anthropic\Core\Exceptions\RetryableException` makes the SDK retry the attempt. Once retries run out, that same exception is thrown unchanged. It suits the busy store.
- A PSR-18 `ClientExceptionInterface` is treated as a connection error and surfaces as `APIConnectionException`. If his store lookup uses a PSR-18 client and its exception escapes, it appears in that form.